**I've used `document` blocks plenty. To hand a file to Claude's code execution tool, I assume I wrap the ID in `source` the same way?**

Not for this block. Files bound for the code execution tool go in a `container_upload` content block, which is flat: `file_id` sits directly beside `type`, and there is no `source` object.

```json
{
  "type": "container_upload",
  "file_id": "file_011CNha8iCJcU1wXNR6q4V8w"
}
```

Compare that with the nested shape that `document` and `image` blocks use in the Messages API:

```json
{"type": "document", "source": {"type": "file", "file_id": "file_011CNha8iCJcU1wXNR6q4V8w"}}
```

In both cases the ID is the `id` you received when uploading through the Claude Files API. If a helper function of yours builds all three block types, give `container_upload` its own branch.